A junior developer at a bike-shop point-of-sale company has been handed a ticket that reads "sign us up so retail chains can keep their Claude data in their own storage." He has an ordinary member login to the company's Anthropic organization and assumes there is an open sign-up form.

The ticket describes becoming an Enterprise Frontier Safeguards (EFS) platform on Amazon Bedrock, and he can't complete it alone. The company first needs permission to apply as a platform, which comes from both its Anthropic account team and its AWS account team.

Two command-line tools are also required:

- AWS CLI, version 2.42.0 or later
- the `ant` CLI, signed in to the Anthropic organization as an Organization Admin

His next moves are to get the permission request to both account teams, check the installed AWS CLI version, and involve someone who has the Organization Admin role.